`Variants` and `message_param` are the names that type checkers use for the message union in v2 of the Claude API Ruby SDK (API version `2026-10-21`). Sorbet code writes `Anthropic::MessageParam::Variants`, because plain `Anthropic::MessageParam` as a type rejects instances. `MessageParam::OrHash` is gone, though each of the user, assistant, and system classes has its own `OrHash`. RBS code writes `Anthropic::Models::message_param`, since a value typed `Anthropic::MessageParam` has no `role` or `content`. In beta, use `BetaMessageParam::Variants` and `Anthropic::Models::Beta::beta_message_param`.